**Terraform or a direct Admin API call for Claude organization tasks**

Invites, usage reports, and Developer API keys are handled by calling Anthropic's Admin API yourself. A different set of administrative objects can be declared in Terraform: workspaces and their members, service accounts, federation rules, encryption keys, and OpenTelemetry destinations. The Anthropic Terraform provider manages these through its organization resources, such as `anthropic_workspace_member` and `anthropic_federation_rule`, which make Admin API calls on your behalf.